The Cloze MCP Server, listed in the Claude Marketplace as Cloze MCP, provides 20 tools. In alphabetical order they are `about_me`, `add_note`, `add_todo`, `full_content`, `person_add`, `person_change`, `person_count`, `person_find`, `person_find_steps`, `person_tags`, `person_views`, `project_add`, `project_change`, `project_count`, `project_find`, `project_find_steps`, `project_tags`, `project_views`, `save_draft` and `timeline`. These tools are what the listing shows for working with Cloze Relationship Management data.